**I wrote my error handler for async tools around 400 `invalid_request_error`. I'm using message threads. Is there another status that I should be catching?**

Yes, handle 404 as well. On a message thread, a Claude Messages API request that uses async tools and sends a tool result can get a 404 error, `thread_not_found`. That is in addition to the 400 validation errors.

A request uses async tools when it has the wait tool, a running result, or a late result. A handler that looks only for `invalid_request_error` with status 400 would miss the thread case, so add a branch for `thread_not_found` wherever your code sends tool results on a thread.